**Q: If I add images to my chatbot, do I need to rebuild the request and response flow? I'm picturing some separate vision pipeline.**

No rebuild is needed. A Claude API conversation with images works just like a text-only one. Your server sends a user message to Claude, and the difference is that this message contains both an image block (the picture) and a text block (your question or instruction). Claude responds with a text block containing its analysis of the image. So if a user uploads a photo and asks what it shows, your server puts the photo and the question in one user message, then reads Claude's text reply as it would for any other turn.